**One install for several kinds of healthcare work**

Payer teams, provider teams, pharma users, researchers and engineers doing general healthcare development can all draw on the same package. Carrying every skill together stays cheap because a skill is loaded only when the work at hand makes it relevant, so a user installs the bundle a single time and uses whichever parts apply. That package is the experimental Claude for Healthcare plugin, which Anthropic keeps in the anthropics/healthcare repository on GitHub.